**Shape of a `messages` entry in Inference hooks**

Every item in the `messages` array of an Inference hooks request pairs a `role` with a `content` array. The role is `user` or `assistant`. Blocks in `content` are discriminated by `type`: `text`, `tool_use`, `tool_result`, or `attachment`, and a `text` block keeps its text in a field also named `text`. Tool results sit under the `user` role, as in the public Messages API content model. Only Claude Enterprise organizations can use Inference hooks, which send this data to their AI security server.

```json
{ "role": "user", "content": [{ "type": "text", "text": "Summarize the attached report." }] }
```